**Q: If a widget Claude built for my Android phone pulls data from a website all day, whose job is it to follow that site's rules?**

Yours. With custom home screen widgets in Claude for Android, the user is responsible for following the terms of the services the widget uses, and that includes any limits a service places on automated access.

On attribution, some sites ask for a credit when their data is used. For some of those sites, the widget's page names where the data came from. You can open that page by tapping the widget outside its buttons or by tapping it in Artifacts. The feature is in beta on the Pro, Max, and Ultra plans.